Marcus, a freelance developer, asked Claude Code for ways to automate his client's project and got a short list with only a couple of items under each heading. He cares mostly about automatic actions when files are edited and would like more choice there.

The short list is intended. The `claude-automation-recommender` skill, part of the claude-code-setup plugin in Anthropic's anthropics/claude-plugins-official repository, tells Claude to surface only the top 1-2 most valuable automations per category so that the user is not overwhelmed. The rule changes when a user asks for one specific type: Claude is then told to focus only on that type and give 3-5 recommendations.

The automatic actions Marcus wants are hooks, which act on tool events. Asking "what hooks should I use?", an example prompt from the plugin's README, narrows the skill to hooks and brings the longer list.